The Bash tool on Claude Platform is defined by a schema and has a reference implementation that developers can consult while building with the Claude API. It also comes with security considerations. Adopting the Bash tool therefore involves three subjects: the schema, the reference implementation and the security points, and the last of these is as much a part of the tool as the first two.